How much did each claude.ai project spend last month, and which cost code covers it? A Claude Enterprise organization can answer both questions with one report by grouping usage and cost on the project and on a project tag, the label that the organization puts on a project. Grouping on only one of the two also works. These breakdowns come from the Usage and Cost Analytics API and are still in beta, under the header `analytics-usage-cost-2026-08-24`.